**Q: Where do I get an `org:admin` token for the Claude API Federation endpoints?**

There are two ways to obtain the OAuth access token with the `org:admin` scope that these endpoints require. The first is to log in from the command line and request the scope:

```bash
ant auth login --scope org:admin
```

The second is to obtain the token from a workload identity federation rule. Workload identity federation is abbreviated WIF, and the related guide is titled "Manage WIF with the Admin API."

A token from either route works for the Federation endpoints, which cover federation issuers, federation rules and federation rule workspaces. An Admin API key cannot stand in for the token, because these endpoints do not accept one.